The design note for a museum's membership help chat has an empty heading: what the back end should do besides passing text along. The developer has already decided to wrap the Python chatbot code, which calls the Claude API, in an HTTP service.

Three characteristics are worth considering for a Claude support chatbot's HTTP service:

- **Server-Sent Events (SSE)** stream responses from server to client in real time, so a member asking about guest passes gets a smooth, interactive exchange.
- **Caching** can make responses faster and avoid API calls that are not needed.
- **Context retention** keeps a conversation continuous when a member navigates away, perhaps to check exhibition dates, and then returns.

These are characteristics the service could have, offered as suggestions. The service itself could be built with Flask or FastAPI, for example, taking in the member's message and returning Claude's response.